**Q: New to Elasticsearch here. After I run the hybrid search evaluation from the Claude Cookbook, do I have to remove the index by hand?**

No, the code removes it for you. In the Claude Cookbook guide "Enhancing RAG with contextual retrieval" (September 13, 2024), the Python function `evaluate_db_advanced` builds an Elasticsearch index named `contextual_bm25_index` for BM25 keyword search, wraps the evaluation in a `try` block, and deletes the index in the `finally` block:

```python
finally:
    # Delete the Elasticsearch index
    if es_bm25.es_client.indices.exists(index=es_bm25.index_name):
        es_bm25.es_client.indices.delete(index=es_bm25.index_name)
        print(f"Deleted Elasticsearch index: {es_bm25.index_name}")
```

Here `es_bm25` is the guide's wrapper object, which holds the Elasticsearch client and the index name. The code checks that the index exists before deleting it. The guide's run ended with the line `Deleted Elasticsearch index: contextual_bm25_index`.